The iOS Simulator pane is the dedicated pane that Claude Desktop opens when Claude runs and tests an iOS app from the Code tab. Desktop uses it instead of controlling your screen. The pane doesn't use screen control, and it works without enabling computer use, the separate feature that lets Claude open apps and operate your desktop.